# How to move an apply-time error to plan time in the Anthropic Terraform provider

REVIEW.md in anthropics/terraform-provider-anthropic lets a contributor add a plan-time error, through a validator, `ValidateConfig` or `ModifyPlan`, provided each plan it rejects would already have failed at apply on the base branch. Nobody had such a configuration working, so the price is accepted: a previously passing `terraform plan` gate turns red, and the rest of the workspace waits until the configuration is corrected.

1. **Confirm that the failure is universal.** The apply has to fail for everyone. If the limit varies with the organization, the platform or an enabled feature, the exception does not apply.
2. **Show the failure on the base.** Put the configuration and the API's error in the pull request, or include a test that pins the failure.
3. **Raise the error only on a plan that would send the failing request.** Terraform also validates an imported resource's configuration whose block leaves out the argument or nested block, and it validates under `plan -generate-config-out` and `plan -destroy`. A value can also be unknown at plan time. All of these must work as they do on the base.
4. **Choose where the error lives.** Step 3 can mean using `ModifyPlan`, where the planned action is known, instead of a validator.
5. **Expect CI to object.** The `breaking-changes` job, which compares base and head behaviour, never applies anything. It cannot tell that the base's apply failed, and it reports the moved error as `rejected`. The job has no allowlist and no knowledge of REVIEW.md's two allowed cases (this one and a break with a state migration), so it is often red on them. Its findings have to be read: red does not prove a break, and green does not prove that the conditions hold.